**Overrides that read a running classifier**

When an override's `if` in `.claude/approvals.yml` reads a classifier, such as `claude/code_review`, the **Claude Approvals** check normally waits for the classifier's run and stays in progress while it is going. The check can finish early when the approvals already meet every verdict that the rule could still pick, unless the classifier's `tools` list `reviewers`. With a policy file in a subdirectory, list such a classifier only under `advisory`, the key that runs classifiers without depending on their answers. If you reran one classifier, its earlier answer can count until the new one arrives.